**MCP tunnel `doctor` reports a DNS, TCP or TLS failure**

*I ran the tunnel client's `doctor` diagnostic on two Claude Enterprise MCP tunnel installs. One fails on TCP, the other on TLS. I figured TLS always means a bad certificate, so is the firewall ruled out for that one?*

It isn't ruled out. For the TLS failure, the deciding question is whether a forward proxy intercepts TLS on your network. If one does, apply the fix for the `certificate signed by unknown authority` error. If none does, the firewall is what you should check.

The TCP failure is handled the same way as a DNS failure: take the list of outbound connections that the tunnel stack makes and compare your firewall rules against it.